Five jobs in working with Word files each rely on a separate tool. Extracting text needs pandoc (`sudo apt-get install pandoc`). Building a new document needs docx (`npm install -g docx`). Producing a PDF needs LibreOffice (`sudo apt-get install libreoffice`). Turning PDF pages into images with `pdftoppm` needs Poppler (`sudo apt-get install poppler-utils`). Parsing XML securely needs defusedxml (`pip install defusedxml`). Together these are the required dependencies of the docx skill in the resume-generator demo of anthropics/claude-agent-sdk-demos, installed when missing.